Any organization that has data retention or HIPAA requirements should review how data is handled on Claude in Microsoft Foundry first and send data only afterward. Although access comes through Microsoft's platform, Anthropic's data use terms (https://www.anthropic.com/legal) apply to the customer, and Anthropic supplies its safety and data commitments. In this arrangement Anthropic acts as an independent processor for Microsoft.